`requireBearerAuth`, exported from `@modelcontextprotocol/express`, adds bearer-token checking to a Model Context Protocol (MCP) server built on the TypeScript SDK v2. The handler from `createMcpHandler` verifies no tokens, so any server exposed beyond localhost should place `requireBearerAuth` in front of its route. It takes a `verifier` (an `OAuthTokenVerifier`), the `requiredScopes`, and an `expectedResource`, the server's own URL. Below, `nodeHandler` is the handler adapted to Express by `toNodeHandler`.

```typescript
const serverUrl = new URL("https://mcp.example.com/mcp");
const requireAuth = requireBearerAuth({ verifier, requiredScopes: ["mcp"], expectedResource: serverUrl });
app.all("/mcp", requireAuth, (req, res) => void nodeHandler(req, res, req.body));
```